The patcher is the agent that writes fixes in the pull request review crew, a quickstart in anthropics/claude-quickstarts. When a finding's fix did not stand, a later push sends that finding back to the patcher only if its file changed since the last review. If the file did not change, the crew's comment keeps what the patcher said before.